**Q: My understanding is that a slow Claude Code hook doesn't only waste time on its own; it holds up the work too. Have I got that right?**

You have. The advanced reference of the hook-development skill, in the plugin-dev plugin from `anthropics/claude-plugins-official`, lists long-running hooks among its common pitfalls. Its bad example is a hook that takes 2 minutes, simulated with `sleep 120`, and it says that such a hook will time out and block the workflow. Two of the best practices in the same file bear on this: set appropriate timeouts for each hook type, and track hook execution time.

```bash
# BAD: Hook takes 2 minutes to run
sleep 120
# This will timeout and block the workflow
```